The `paths:` setting scopes a Claude Code rule to particular files. A rule is a specific constraint or convention given to Claude, such as requiring all API handlers to validate input with Zod. When a rule matters only for one part of a codebase, for example `src/api/**`, scoping it with `paths:` keeps it out of context during unrelated work. Anthropic's June 18, 2026 article on steering Claude Code describes path-scoped rules as loading only when matching files are touched.